Chasing lower latency, a developer of a voice assistant for movie showtimes wrote a parser for half-finished JSON, hoping to start loading a cinema's page while the address is still arriving.

That parser has no work to do with Claude's browser use tool (`browser_toolset_20260801`). When a response from `claude-opus-5-6` is streamed, the `input` of each member call (one browser operation, such as `navigate` or `type`) arrives as a single complete `input_json_delta`. It isn't split into fragments.

A complete input is still not the signal to act. One turn may hold several calls, known as a batch action, so the application waits for the turn to finish. It then runs every `tool_use` block in the order given and returns one `tool_result` per block in a new `user` message, matched by `tool_use_id` and echoing `toolset_name`.